**Q: Where does Claude actually show up when I use the Google Workspace add-on?**

In a sidebar. The Claude for Google Workspace add-on, which Anthropic announced in public beta on October 6, 2026, opens Claude in a panel next to the file you are working on. That file can be a document in Google Docs, a spreadsheet in Google Sheets, or a slide deck in Google Slides. If you have a quarterly deck open in Slides, for instance, Claude appears in the sidebar beside that deck.